**Parsing the dates, including the empty one**

A data analyst, Lucía, loads API responses into a report on her museum's integrations. Her date parser handles two columns and then crashes on a third, where it finds no date at all.

The responses come from the Claude API's beta Update Bundle Credential endpoint, which changes a secret that a Claude Tag Bundle holds for an outside service. Its example response has three time-related fields:

```json
{
  "created_at": "2026-12-09T18:00:00Z",
  "last_used_at": null,
  "updated_at": "2026-12-09T18:00:00Z"
}
```

`created_at` and `updated_at` are timestamp strings in UTC, marked by the trailing `Z`. `last_used_at` can be `null`, as it is here, even in a successful HTTP 200 response. Lucía's fix is to test `last_used_at` for `null` before parsing it, and to read the other two values as UTC rather than as her local time.